**Keeping the approval prompt without unblocking tools**

Thirty-one write tools of Claude Desktop's local Microsoft 365 connector can run without a prompt: 16 for mail (among them `outlook_batch_delete_messages` and `outlook_create_filter`), 11 for files and lists (including `sharepoint_delete_item` and `sharepoint_create_sharing_link`), plus `onenote_create_page`, `onenote_delete_page`, `onenote_update_page`, and `teams_create_chat`. An administrator who wants users asked each time gives every such tool the value `"ask"` in the entry's `toolPolicy`. A tool that should stay blocked must not be listed that way, because an exact-name `"ask"` wins over a `"blocked"` set for `"*"` or a wildcard.